If the author of a Model Context Protocol (MCP) Specification Enhancement Proposal (SEP) pulls the proposal back, either that author or the sponsor who represents the backing group marks it `withdrawn`. Completion and replacement are left to the sponsor alone. A SEP whose artifacts are all complete and whose PR is merged is the one the sponsor labels `final`, and a SEP that a newer proposal has replaced is the one the sponsor moves to `superseded`.